**Q: How long does the token from a Linked billing connection last, and must the customer approve every time it dies?**

It expires within 1 hour. In Linked billing (beta on the Claude API), a connection is the link between your OAuth app and one customer's Claude organization. Each connection gives you an access token that can bill that customer and nobody else. The customer doesn't have to approve at each expiry if you hold a refresh token, which obtains new access tokens without asking them again. Refresh tokens aren't automatic: you get them by turning on **Offline access** on the app's **Permissions** tab and asking for `billing:attribution offline_access` when the customer approves.